**Isolated shell commands suddenly need approval**

Sofia runs a test-fixing agent in her build pipeline, with its shell commands isolated from the rest of the machine. Those commands used to run with no approval step. After an upgrade, they are no longer approved automatically.

Version 0.3.325 of the Claude Agent SDK for TypeScript changed the `sandbox` option on this point. Since that release, sandboxed Bash commands are no longer auto-approved unless `autoAllowBashIfSandboxed: true` is set. Turning the sandbox on is no longer enough on its own.

If Sofia wants the earlier behavior in her unattended pipeline, she sets `autoAllowBashIfSandboxed: true`. If she prefers that being sandboxed not earn a command automatic approval, she leaves the setting out.